**We have a parent org with several linked orgs. Can one key list the plugins of each child?**

It depends on the key. On List Plugins (`GET /v1/organizations/plugins`) in the Claude API for Claude Enterprise, a key with the `read:org_audit` or `read:compliance_org_data` scope that was created for all of a parent organization's linked organizations can set `organization_id` to a child of that parent. The call then reads the child instead of the organization the key was created in. Give the child's UUID or its `org_`-prefixed ID. Every other key may pass only its own organization's ID there. A key that has no organization of its own must include `organization_id` on every request. `read:compliance_org_data` works only while the Compliance API is enabled.